Out of habit from other projects, a data analyst pasted her Anthropic key into a `.env` file in the project folder. Now the step that creates the agent for a finance chat demo is not picking it up.

That is expected in the copilot-kit-ag-ui quickstart in anthropics/claude-quickstarts. Provisioning, the step that creates the Claude Managed Agent and its cloud environment, is done by `ant apply`, and `ant apply` does not read `.env`. It needs one of two things: a login made with `ant auth login`, or `ANTHROPIC_API_KEY` exported in the shell. The login route looks like this:

```sh
ant auth login
ant apply --yes agents environments
```

If she prefers the key, she exports `ANTHROPIC_API_KEY` in the same shell and then runs the second command.